The caching check in `/claude-api latency-optimize`, the Claude API skill's workflow for shortening waits, is done by reading the application's call loop. It rules out one omission, a cache breakpoint that was never set, and then examines three parts of the request: the earlier messages, the `system` prompt and the `tools` list. For each, the question is whether any code edits, trims or reorders it between one call and the next. The check reports the location of any such code, and if there is none, it states that plainly.